`concepts/rate-limiting-strategy.md` is the file on rate limits in `build-zoom-rest-api-app`, the Zoom REST API reference skill of the partner-built Zoom plugin in Anthropic's knowledge-work-plugins repository. The skill describes the API's limits as plan-based, and this file covers the limits by plan, retry patterns and request queuing. Newcomers following the skill's Quick Start Path reach it at step five, "Handle rate limits", after creating their first meeting and before setting up webhooks.